A fiction-writing app passes each declined prompt down a list of two Claude models, `claude-haiku-5-5` and `claude-sonnet-5-5`. The developer assumed that one of them would always respond, and never designed a screen for the case where neither does.

In a manual retry loop against the Claude API, the last refusal stands. Once every model has declined, the loop runs out of entries, and the final response still has `stop_reason` set to `refusal`. What the writer sees at that point is a message that the application supplies. A check after the loop covers it in the Python SDK:

```python
if response.stop_reason == "refusal":
    print("We couldn't help with that one. Try rewording your prompt.")
```

Another model can usually answer a refused request, but not always, so this branch belongs in any app that retries on its own.